During testing of a travel booking app, a QA engineer notices that the embedded Zoom support chat loads, yet the Android side sometimes seems to hear nothing from it. He asks the developers what connects the web page to the native code and what has to happen first.

The partner-built Zoom plugin in Anthropic's knowledge-work-plugins repository addresses this in its `virtual-agent/android` skill. An Android app embedding Zoom Virtual Agent registers a JavaScript bridge, the link through which the page in the WebView calls native Java or Kotlin code. The bridge is registered for three names: `exitHandler`, `commonHandler` and `support_handoff`.

The skill also sets a hard guardrail on order: "Initialize handlers before expecting JS callbacks." The team therefore has two things to check: that all three names are registered, and that the handlers are initialized before the app counts on any callback from JavaScript.